**The DynamicWhere.ex plugin for Claude ships just one skill, right? And does it cover only the core library?**

One skill is correct. The DynamicWhere.ex plugin in the Claude marketplace includes a single skill, named `dynamicwhere`, in lowercase and without the `.ex` suffix. Its coverage goes beyond the core library, though: the skill is an API reference for the DynamicWhere.ex .NET library and also for the library's Policies packages. DynamicWhere.ex is a library for dynamic filtering, sorting, paging, joins and grouping on Entity Framework Core, and the plugin that carries this skill helps Claude write correct C# and JSON for it.